**Q: Since the metadata comes from my own HTTPS domain, nobody can pose as my local MCP client. Correct?**

Not when it redirects to localhost. SEP-991, a Model Context Protocol (MCP) proposal created 2025-07-07, warns that Client ID Metadata Documents (JSON client descriptions hosted at the URL used as `client_id`) cannot prevent localhost URL impersonation alone. An attacker can:

1. Provide your metadata URL as their `client_id`.
2. Bind to the same localhost port that your client uses.
3. Intercept the authorization code when the user approves.

Detection is difficult because the server sees the correct metadata document and the user sees the correct client name. SEP-991 is Final and historical, so the current MCP specification governs present requirements.